An empty `allowed_hosts` leaves the web tools of Claude Managed Agents with nothing to return. In an environment using `limited` networking, `web_search` yields no search result and `web_fetch` yields no page until hosts are listed. The remedy is to add the sites that the job reads to `allowed_hosts`. Each addition has a wider effect than enabling the web tools for that site, because a listed host is open to the sandbox too.